A junior developer at a transit agency ran a review on a long change and got feedback across many topics. He cared mostly about one function that runs on every arrival-time lookup, and he asked a teammate how to steer the next review.

She pointed him to the three tips in the code-review skill of Anthropic's Engineering plugin, published in anthropics/knowledge-work-plugins:

1. Provide context. Statements such as "This is a hot path" or "This handles PII" help focus the review.
2. Specify concerns. A request such as "Focus on security" narrows the review.
3. Include tests, so that test coverage and quality are checked too.

On his next `/code-review` run, he wrote "This is a hot path" about the lookup function, stated which concern mattered to him, and included the test file along with the change.